PDF.net, the Claude plugin that connects to pdf.net, handles four file operations beyond editing and generating documents. It merges up to 20 PDFs, splits a PDF by page range, compresses PDFs, and converts them to other formats. The conversion targets named in its Claude marketplace listing are Word, Excel and PowerPoint.